**More logging won't reveal the reason**

A Lambda function that writes auction-lot descriptions can't sign in to the Claude API. The developer has logged the entire response and still sees only a `401` `authentication_error` with the message `Authentication failed`.

The function uses Workload Identity Federation (WIF), which exchanges an AWS-signed identity token for an Anthropic access token. A rejected exchange returns this opaque response, so the explanation has to be looked up elsewhere. The deny reason is on the authentication history page in the Claude Console:

`platform.claude.com/keys/workload-identity?tab=history`

Two causes are the most common. For tokens from AWS STS `GetWebIdentityToken`, as in this function, it is an `iss` mismatch: the account's STS issuer URL must match the registered `issuer_url` exactly. For EKS projected tokens, it is an `aud` that doesn't match the federation rule, fixed by projecting a token with `audience: https://api.anthropic.com`.